**I assumed that as a Claude for Government tenant admin I'd have to ask each organization's Owner to change users or settings for me. Is that right?**

No. On the tenant Organizations page in Claude for Government, click the organization's name and its organization admin view opens. While you're in that view you act as an Owner of that organization, which lets you manage its users, seats and settings directly.

So if one organization needs a setting changed, you can open it from the list and make the change yourself. Keep in mind that you're working with Owner access to that organization while you do it.